Marcus wrote a Python function that looks up the current time for his gym's booking bot, then described it to Claude on Google Cloud's Vertex AI as a tool. He expected the function to fire by itself, yet the breakpoint he set inside it was never reached.

In multi-turn tool use with Claude, the work is split between two sides. Claude asks for a tool by sending a ToolUse block in its response. The developer's own server calls the function and sends the output back to Claude in a ToolResult block. Marcus therefore needs code that reads Claude's response, notices a request such as `get_current_datetime`, calls the matching function and returns the result in a ToolResult block. Claude may answer that with another ToolUse block, for instance for `add_duration_to_datetime`, and the server handles the new request in the same way.